**Response fields of "Get Claude-generated file metadata"**

The Claude Compliance API endpoint `GET /v1/compliance/apps/chats/generated-files/{claude_gen_file_id}` returns seven fields about a file that the assistant created via tool use: `id`, `claude_chat_id`, `created_at`, `filename`, `md5`, `mime_type` and `size_bytes`. Two of them, `id` and `filename`, are always strings. The remaining five can be null. A 200 response has this shape, shown with placeholder values:

```json
{
  "id": "id",
  "claude_chat_id": "claude_chat_id",
  "created_at": "2019-12-27T18:11:19.117Z",
  "filename": "filename",
  "md5": "md5",
  "mime_type": "mime_type",
  "size_bytes": 0
}
```